Priyanka is a director of engineering preparing her quarterly planning. Her teams complain that they get woken up too often for nothing, and she wonders whether outages are becoming more frequent and whether people actually answer when a problem is passed up the chain. She wants answers for the whole company, not one squad.

The incident.io connector in the Claude marketplace covers this kind of analysis. According to its listing, it can "Analyze incident trends, escalation response rates, and alert noise across your organization." Each item fits one of her questions: incident trends for whether problems are growing, escalation response rates for whether escalations get answered, and alert noise for the complaints about pointless wake-ups. After adding the connector through "Add to Claude", she can ask about all three from Claude.